Omar is wrapping several Claude API resources in one generic Go interface that expects both a list call and a fetch-by-ID call. The pattern breaks at `/v1/compliance/review/notices`, where he can't find a way to request a single entry.

Compliance review notices have exactly one method in the Anthropic Go SDK (anthropic-sdk-go): the beta `client.Beta.Compliance.Review.Notices.List`. It calls GET /v1/compliance/review/notices and returns `*pagination.PageCursor[anthropic.BetaComplianceReviewNotice]`, a cursor page of notices, plus an error. The call takes a context and an `anthropic.BetaComplianceReviewNoticeListParams` value, with no ID. Since the Notices service offers no `Get`, Omar's wrapper for notices has to be list-only.

```go
// client is an existing SDK client
page, err := client.Beta.Compliance.Review.Notices.List(ctx, anthropic.BetaComplianceReviewNoticeListParams{})
if err != nil {
	return err
}
```